Ben wants a stronger model backing up Claude Code, but his needs shift. One day he decides halfway through a session, another day he wants a standing default, and sometimes he wants a one-off trial.

Claude Code's advisor, a second model that Claude consults at key moments, can be set in three ways that match these cases:

- The `/advisor` command sets or changes the advisor mid-session and saves it as the default.
- The `advisorModel` setting in a settings file configures a persistent default.
- The `--advisor` flag sets it at launch for a single session.

For the trial, Ben launches with the flag, which leaves his saved setting unchanged:

```bash
claude --advisor opus
```

All three routes require a main model that supports the advisor. The feature is deprecated and turns off in January 2027.